A spreadsheet that compared Claude platforms on direct model prompting would repeat the same value in all seven rows. The Claude API row would say Available, all models. So would the three AWS rows (Amazon Bedrock, Amazon Bedrock (bedrock-runtime) and Claude Platform on AWS), the two Google Cloud rows (Anthropic managed and Google managed) and the Microsoft Foundry row. The feature with this uniform support is the Messages API.